**Two duties of code that receives Zoom webhooks**

Beyond being idempotent (safe to run on a repeated delivery), code that receives Zoom webhooks has two further jobs in the troubleshooting advice of the partner-built Zoom plugin for Claude. That advice is found in `common-issues.md`, within the anthropics/knowledge-work-plugins repository on GitHub. The first job is to verify signatures. The second is to handle `endpoint.url_validation`.